A team that routes some requests to Claude Opus 4.8 and others to Claude Haiku 4.5 needs two different system prompt texts for questions about children's medicine doses. Claude Haiku 4.5 has wording of its own, as do Claude Haiku 5.5, Claude Sonnet 4.6 and Claude Sonnet 5.6. The Opus 4.8 requests take text common to Claude Opus 4.6, 4.7, 4.8, 5 and 5.5, Claude Sonnet 5 and 5.5, and Claude Fable 5 and 5.1. That common text is Anthropic's shared medication dosing block, written inside `<medical_guidance>` tags.